Two details decide how a team gets fast mode for Claude Fable 5.2 Messages API requests when it works through Claude in Microsoft Foundry. The first is hosting: the feature is offered for deployments hosted on Anthropic. The second is the identifier, because on this platform fast mode has a dedicated model ID, `claude-fable-5-2-fast`.